**Capital Structure sub-table in the S&P Global IB/M&A tear sheet**

Capital Structure is a compact sub-table placed below the financial summary in the investment banking / M&A tear sheet of S&P Global's tear-sheet skill. Its rows are Total Debt, Cash & Equivalents, Net Debt, Net Debt / EBITDA and S&P Credit Rating. Claude is told to fill it from the balance sheet data already retrieved and to omit the credit rating row if no rating is available. The skill describes the sub-table as standard in any banker's company profile.